**Decision guide: choosing a practice setting in the employment-legal plugin**

The cold-start-interview skill of the employment-legal plugin, part of Anthropic's claude-for-legal repository, asks where the user practices. The choice changes how the rest of the interview runs and feeds the escalation framing of every skill in the plugin.

**If nobody sits above you, choose solo / small firm (no hierarchy).** Claude is told to skip or reframe approval-chain questions and to ask when you call in outside counsel or a colleague for a second opinion. Escalation becomes "consult" rather than "route for approval". Your escalation table has no internal tiers above you and lists outside counsel, an insurer or "no further escalation". Skills frame escalation as "call outside counsel".

**If you work at a midsize or large firm, or in-house, choose accordingly.** Expect questions on your reporting line, on who approves terminations above the severance threshold, and on who signs off on RIFs (reductions in force). In-house framing is "loop in GC", meaning the general counsel.

**If you work in government, legal aid or a clinic, choose that option.** The interview follows a supervision model. It asks who reviews work product, how sign-off works for client communications, and whether a supervising attorney of record is assigned per matter. Clinic framing is "route to supervising attorney".

**If none applies, say so.** The skill's examples include international arbitration, public international law, amicus-only work, academic consulting, a pro bono panel, tribal court, military justice and maritime practice. Claude invites you to describe the work in your own words, builds the profile from that description, and flags which template fields were filled, adapted or left empty as inapplicable. The skill reasons that a forced-fit profile is worse than a sparse one built from what is actually true.